Claude Platform on AWS workspaces have their API requests processed, their inference run and their content stored on AWS infrastructure, all by Anthropic. Workspace content includes prompts, outputs, files, Skills and batches. One exception depends on a date: for a workspace created before September 18, 2026, 00:00 UTC, Anthropic might do that processing, storage and inference outside AWS. Whether a workspace is older or newer than the cutoff, subservices might change without notice.